**A new EFS bucket built from an earlier setup file**

Fixed IAM role names like `anthropic-efs-ingest` on a bucket that has never passed testing point to an earlier setup file. Anthropic rejects that bucket, and role edits won't change the result. Remove the storage destination and begin again in **Connect storage**, choosing a new bucket name and using the supplied file or values. Terraform users work in a fresh folder and run no apply in the old one. Afterward, roles that no other bucket uses can go, followed by the unused bucket. In the Enterprise Frontier Safeguards (EFS) beta on Amazon S3, **Test setup** reports this as "Anthropic could not assume the verify role".